Consistent decisioning across systems of record, and risk operations that scale in regulated environments, are the outcomes Dun & Bradstreet ties to its Claude plugin. The foundation for them, in the company's telling, is policy-driven logic combined with verified risk data anchored in the D‑U‑N‑S® Number, described by Dun & Bradstreet as the global standard business identifier. These claims appear in the Claude marketplace listing for D&B Risk Analytics.